Working alone on a mobile app's backend, Dmitri likes the idea of an AI security check but has no wish to open a pull request and wait for a workflow just to see the results. He already writes code with Claude Code.

According to the README of anthropics/claude-code-security-review, he has the check already. Claude Code ships by default with a slash command, a command typed with a leading `/`, named `/security-review`. The README says it provides the same security analysis capabilities as the workflow of the Claude Code Security Reviewer, the GitHub Action that analyzes pull requests for vulnerabilities.

The difference is where the analysis happens. The GitHub Action runs as a workflow on a repository's pull requests, while `/security-review` is integrated directly into the Claude Code development environment. Because the command ships by default, Dmitri can use it without adding a workflow file.